A professor planning a study of dangerous capabilities wants to test an unreleased Claude model before the public sees it. Her grant proposal draft names Anthropic's free research credits as the way to get it.

That line has to go. Anthropic's External Researcher Access Program, which gives free API credits for high-priority AI safety and alignment research, covers the standard model suite only. Non-standard, nonpublic and experimental models can't be reached through it, a limit that Anthropic ties to keeping a free, high-volume program sustainable.

Access of the kind she wants is reserved for a very limited number of pre-deployment testing partnerships, and those partnerships are not part of the program. Anthropic says it may consider expanding access to additional models in the future. An application to the program should rest on research that standard models can support.